**Q: I coordinate studies, and I always want to know how every vial gets tracked from the pharmacy shelf to its final fate. What does Anthropic's clinical-trial-protocol skill put in the protocol about that?**

Tracking falls under "Dispensing and Accountability" in Section 6.3 of the protocol. The skill, from the anthropics/healthcare repository, asks for a dispensing process with pharmacy verification and double-check procedures, along with drug accountability logs and subject ID assignment. Documentation must record the date dispensed, quantity, lot number and expiration date. For leftover product, Claude is told to describe procedures for return and reconciliation of unused product and for destruction of expired or unused product. An audit trail, meaning record-keeping for regulatory inspection, completes the list.